A city's permitting department wants its Claude workspace ready by Monday, but nobody has decided who will lead it. Joel, who administers the deployment, is considering entering a colleague's address as a stand-in just to finish the form.

Claude for Government doesn't need a placeholder. In the **Add organization** section of the Organizations page, a tenant administrator can leave **Primary Owner email (optional)** blank. Joel then manages the new organization, meaning the department's workspace of users, seats, spend caps and settings, himself. Once people join, he can make one of them Primary Owner on the organization's **Users** page. A colleague who already has an account would be the wrong entry anyway, since that field is only for someone with no account in the tenant yet, at an address on a verified domain.